Priya looks after the firewall at a mid-sized accounting firm. A colleague has asked her to open whatever the AI helper inside Excel and Word needs, and she has found two different lists of domains. The Claude for M365 Office add-ins have two network allowlists, and the right one depends on how staff sign in and where inference requests go.

If employees sign in with Claude accounts and inference goes to `api.anthropic.com`, Priya uses the Anthropic API list, known as 1P. If employees sign in with Microsoft Entra ID and inference goes to the firm's LLM gateway, Amazon Bedrock, Google Cloud Vertex AI, or Microsoft Foundry, she uses the third-party platform list, known as 3P. Her firm runs its Claude models on Bedrock with Entra ID sign-in, so the 3P list is the one that she applies.